Suppose an agent should compile yesterday's orders into `report.md` every weekday morning. With the Claude API's Managed Agents beta, five body fields describe that job: `agent`, `environment_id`, `initial_events`, `name` and `schedule`.

```json
{
  "name": "Daily order report",
  "schedule": {"type": "cron", "expression": "0 9 * * 1-5", "timezone": "America/Los_Angeles"},
  "agent": {"id": "agent_011CZkYpogX7uDKUyvBTophP", "type": "agent"},
  "environment_id": "env_011CZkZ9X2dpNyB7HsEFoRfW",
  "initial_events": [
    {"type": "user.message", "content": [{"type": "text", "text": "Compile yesterday's orders into report.md."}]}
  ]
}
```

Sending this JSON to `POST /v1/deployments`, the Create Deployment endpoint, produces a scheduled deployment.